# Side by side: an SDK worker and a raw HTTP worker connect Claude API spans to their traces (C#)

Two background workers in the same C# codebase call the Claude API. The first uses the Anthropic C# SDK and the second builds HTTP requests itself. Both teams want the API span, the span for the Claude API's side of a call, to sit inside their own OpenTelemetry traces. A span is a single timed operation, and spans can contain other spans.

## Worker A: Anthropic C# SDK

Worker A needs no header code. It opens a span with `ActivitySource` (namespace `System.Diagnostics`) and calls the SDK before that span closes.

```csharp
var source = new ActivitySource("MyService");

using (source.StartActivity("summarize_issues"))
{
    // parameters holds a user.message event.
    await client.Beta.Sessions.Events.Send(session.ID, parameters);
}
```

From the outside in, the result is `summarize_issues`, then the SDK span, then the API span. The tracer provider, which collects spans, has to subscribe to the worker's own name in addition to the SDK's, so its builder calls both `.AddSource("MyService")` and `.AddSource("com.anthropic.sdk.csharp*")`.

## Worker B: raw HTTP

With no SDK involved, Worker B passes along the trace context itself, meaning the information that identifies the active span. It injects that context into the headers of `request`, using two types from `OpenTelemetry.Context.Propagation`:

```csharp
new TraceContextPropagator().Inject(
    new PropagationContext(Activity.Current?.Context ?? default, Baggage.Current),
    request,
    (carrier, key, value) => carrier.Headers.Add(key, value));
```

The same technique applies when the request goes through any client other than the Anthropic SDK.

| | Worker A | Worker B |
|---|---|---|
| Calls Claude through | Anthropic C# SDK | Raw HTTP or another client |
| Linking step | Call inside its own span | Inject trace context into headers |
| Key type | `ActivitySource` | `TraceContextPropagator` |